Token counting on the Claude API can return the same 400 error that a Messages request gets when a thinking block fails the prefix check. That check, used by models with preserved thinking such as `claude-opus-5-6`, fails when content before a block changed after Claude produced it, or when a thinking block between others was left out or moved. The error looks like this:

```text
messages.1.content.0: Invalid `signature` in `thinking` block. The block is bound to a different conversation. Remove the block, or set `thinking.block_binding.prefix_mismatch_behavior` to "drop_block".
```